**The stop reason as a gate for state changes**

Each response that Claude returns carries a stop reason, which says why generation ended. In the SDK tool runner, a beta helper that automates the tool-calling loop, well-behaved loop bodies inspect this value before modifying anything. In Java, PHP, and C#, a modification cancels the runner's automatic append of the current turn, so it should happen only on a chosen branch.

In Java the gate selects truncated turns inside `for (BetaMessage message : runner)`:

```java
if (BetaStopReason.MAX_TOKENS.equals(message.stopReason().orElse(null))) {
    long current = runner.params().maxTokens();
    if (current >= ceiling) {
        break;
    }
    long doubled = Math.min(current * 2, ceiling);
    runner.setNextParams(runner.params().toBuilder().maxTokens(doubled).build());
}
```

With `ceiling` at an example value of 8192, the loop accepts the truncated response once the limit can grow no further. Turns that finish normally bypass the branch, get appended, and let the loop end when Claude makes no more tool calls.

PHP expresses the same gate after importing `Anthropic\Beta\Messages\BetaStopReason`:

```php
if ($message->stopReason === BetaStopReason::MAX_TOKENS->value) {
    $current = $runner->getParams()['maxTokens'];
    if ($current >= $maxTokenCeiling) {
        break;
    }
    $doubled = min($current * 2, $maxTokenCeiling);
    $runner->setMessagesParams(['maxTokens' => $doubled]);
}
```

Here `$maxTokenCeiling` is also 8192. The cut-off message is discarded, and the following iteration tries again with the larger budget.

C# gates on a different value. Its runner continues only after `tool_use`, `pause_turn`, or `compaction`, and every other stop reason ends the loop even when the code has changed state. A token-limit stop is outside that list, so a doubling branch would not produce a retry there. C# code should modify the runner only when the stop reason is `tool_use`.